**Q: What's with the Zoom Video SDK errors just above 1000? I got a 1003 and have no idea where to look.**

Those are authentication errors, which the Windows troubleshooting guide in the Zoom plugin for Claude groups under "1000+". Your 1003 is `Auth_Wrong_Key_or_Secret`, so verify your credentials. The guide lists five codes in this group:

| Code | Name | What to do |
|---|---|---|
| 1001 | `Auth_Error` | Check the JWT token |
| 1002 | `Auth_Empty_Key_or_Secret` | Provide credentials |
| 1003 | `Auth_Wrong_Key_or_Secret` | Verify credentials |
| 1004 | `Auth_DoesNot_Support_SDK` | Check the SDK version |
| 1005 | `Auth_Disable_SDK` | Contact Zoom support |

Only 1005 sends you to Zoom support.